# Connecting a TypeScript MCP client to a server over stdio

A Model Context Protocol (MCP) client needs two things before Claude can use a server: an open connection and a list of tools in the format that the Anthropic Messages API expects. The MCP "Build an MCP client" tutorial for TypeScript (TypeScript MCP SDK 2.0.0 or higher, Node.js 24 or higher) gets both in one method of its `MCPClient` class, where `this.mcp` is the SDK's `Client` object.

```typescript
async connectToServer(serverCommand: string[]) {
  try {
    this.transport = new StdioClientTransport({
      command: serverCommand[0],
      args: serverCommand.slice(1),
    });
    await this.mcp.connect(this.transport);

    const toolsResult = await this.mcp.listTools();
    this.tools = toolsResult.tools.map((tool) => {
      return {
        name: tool.name,
        description: tool.description,
        input_schema: tool.inputSchema,
      };
    });
  } catch (e) {
    console.log("Failed to connect to MCP server: ", e);
    throw e;
  }
}
```

The parameter `serverCommand` holds the command that starts the server, followed by its arguments. Its first element becomes `command` and the remainder becomes `args`. `StdioClientTransport` receives that command, and `connect` then does three jobs: it launches the server as a subprocess, communicates with it over stdio (standard input and output), and agrees a protocol version with it. The connection remains open until the class's `cleanup` method closes it.

Tool discovery follows at once. `listTools()` returns the server's tools, and the mapping turns each into an Anthropic tool definition. The `name` and `description` fields carry over as they are, while MCP's camel-case `inputSchema` is renamed to the Messages API's `input_schema`.

One limitation comes with this design. The list is fetched a single time, directly after connecting, so this client does not follow later changes to the server's tools.